Site supervisors dictate rough notes into a construction app, and a Claude API agent turns them into the daily log. It narrates before each tool call and then writes a sprawling report, while the supervisor only needs crew, weather, deliveries and delays.

Long visible output is shortened with three levers that reduce output tokens. The prompt can specify an output shape, such as those four short headings. Structured outputs can hold the log to defined fields. Commentary between tool calls can be removed.

Both warnings for this lever apply to the app. A prescribed shape can cut content the task needs: a four-field log leaves nowhere to record a broken crane. And in an agent, shorter replies change what happens next, so the developer runs the whole eval instead of timing one request before calling the change a win.